Suppose a user opens a paused cloud session and sends no message. On a Claude Code self-hosted runner, the process running such sessions on your machines in the Team and Enterprise public beta, that session has loaded but has no work. It is still included among sessions in the init phase, the span between assignment and the child process's init event, which Prometheus sees as `claude_code_self_hosted_runner_initializing_sessions`. With runner and child both on v2.1.337 or later, these loaded, workless sessions are also broken out as `claude_code_self_hosted_runner_ready_idle_sessions`.